Students on a language-tutoring site practise with Claude for dozens of exchanges at a time. The Java backend rebuilds and uploads the whole lesson transcript for each sentence a student types, and its developer wants smaller requests without writing the bookkeeping by hand. The message thread helper in the Java SDK (release 3.2.0 or later) fits. A message thread is a beta Messages API feature that holds a conversation on the server briefly, letting later requests send only new messages. The helper is built from `ThreadCreateParams`, and each turn goes through `send`, which accepts a string:

```java
// create the helper
client.beta().messages().thread(ThreadCreateParams.builder()...build())

// send each turn
thread.send("...")
```

The first `send` creates the thread. On later turns the helper leaves `system` and `tools` out of the request, as the API requires. It keeps the transcript only in memory, so a lesson that must outlive the process needs the application's own copy.